If worker logs from a self-hosted Claude Managed Agents (beta) environment feed a system that ingests structured logs, the default output of the `ant` CLI worker needs changing. The worker logs in `text` format until told otherwise, and `json` is the value meant for structured ingestion. The setting is the `--log-format` flag, shown here on a per-session worker:

```bash
ant beta:worker run --log-format json
```